**Q: Index settings for Contextual BM25 in Elasticsearch?**

Three of them, as written in the Python code of the Claude Cookbook guide "Enhancing RAG with contextual retrieval" (September 13, 2024). Contextual BM25 is keyword search over both a chunk's raw text and its generated context, and its index is configured like this:

```python
"settings": {
    "analysis": {"analyzer": {"default": {"type": "english"}}},
    "similarity": {"default": {"type": "BM25"}},
    "index.queries.cache.enabled": False,
},
```

The first entry makes `english` the default analyzer for the index. The second sets the default similarity to BM25, the probabilistic keyword ranking function that accounts for document length and term saturation. The third turns the index's query cache off. These settings are passed to Elasticsearch when the `ElasticsearchBM25` class creates its index.